Choosing a base image for the Claude apps gateway comes down to matching the C library to the binary that was downloaded. A build whose name ends in `-musl` needs musl in the image, and the other Linux builds need glibc. That library is all the image must provide in the way of dynamic dependencies for the `claude` binary.